**How do I prove the `anthropic` 1.x upgrade is actually finished?**

*My lead wants more than "seems to run." I grepped for the old 0.x patterns when I started and was about to delete those notes.*

Keep the notes. When you move the `anthropic` Python SDK from 0.x to 1.x, the search hits gathered at the start (matches for signal strings like `max_tokens_to_sample`, `_legacy_response` or `import httpx`) serve two purposes. During the work, the list is your checklist of edits. At the end, you run the same searches again, and that second pass is your verification.

For an independent cross-check, run `pyright` or `mypy` with 1.x installed. A type checker flags nearly all of the required edits.